After a furniture retailer merged with a smaller online rival, one developer was asked for "the Claude adoption numbers." The rival's engineers worked through the Claude Platform, while the retailer's office staff used Claude Enterprise. She found two similar-sounding entries under the Admin API reference and assumed they were one service.

They are two separate product analytics APIs, and the right one depends on which Claude product an organization manages. The Claude Code Analytics API serves organizations on the Claude Platform. It takes a Console Admin API key, which an organization admin creates on the Admin keys page in the Claude Console. The Claude Enterprise Analytics API serves Claude Enterprise organizations. It takes an Analytics API key, which the primary owner creates on the API settings page in claude.ai. Her request therefore involves two key types, two places to create them, and two different roles.